**Claude built a chart in my Claude Docs report from our Google Sheets data. The sheet changed this morning but the chart didn't. Isn't it live?**

It isn't. Charts and diagrams in Claude Docs don't update automatically, and that holds even when their data came from a connected app such as Google Sheets or Salesforce. Your chart still reflects the numbers Claude pulled when it last built it. To bring it up to date, ask Claude to pull the latest data from your connected apps. Make the same request any time the underlying figures change and you want the doc to show them.